**Onboarding memo: scope of Claude refusal handling for new team members**

This memo covers where refusals apply on Claude Platform and what our agent code must do about them. A refusal is a response that a safety check declined, and fallback is a retry of the same request on another model.

**Models by family**

- Fable: `claude-fable-5-2`, `claude-fable-5-1`, `claude-fable-5`
- Mythos: `claude-mythos-5-2`, `claude-mythos-5-1`, `claude-mythos-5`
- Opus: `claude-opus-5-6`, `claude-opus-5-5`, `claude-opus-5`
- Sonnet: `claude-sonnet-5-6`, `claude-sonnet-5-5`
- Haiku: `claude-haiku-5-5`

These twelve are the supported models for refusals and fallback.

**Platforms**

Seven platforms carry a stable listing: Microsoft Foundry, Claude Models on Google Cloud (Google managed), Claude Models on Google Cloud (Anthropic managed), Claude Platform on AWS, Amazon Bedrock (bedrock-runtime), Amazon Bedrock and the Claude API. Do not read "stable" as covering every retry mechanism. Server-side fallback, in which the API retries within one request, is in beta. So is client-side fallback, the single setting on an SDK client.

**Agent sessions**

Code that watches a Claude Managed Agents session learns about a refusal from an event. The refusal ends the agent's turn, and the session goes idle. An idle session does not always mean finished work, so whoever handles the idle event must look at why the turn stopped. Mark the turn as refused if the event's `stop_reason` has the type `refusal`, and do the same if its `stop_details` has that type. A match in one of the two fields is enough.